**I've added a step where Claude merges duplicate names in my knowledge graph. How can I tell whether it improves what I find?**

Score before and after that step, which is called entity resolution. For each hand-labeled (gold) document, the Claude Cookbook knowledge graph guide compares raw extractor output with the same entities mapped through `alias_to_canonical`, the dictionary that resolution produces. It then prints the gold names still missing. In this Python, `raw_entities` holds the extracted entities, `gold_names` the gold names for `doc_title`, and `norm` lowercases a name and applies a separate scoring alias map.

```python
resolved = {
    norm(alias_to_canonical.get(e["name"], e["name"]))
    for e in raw_entities
    if e["source_doc"] == doc_title
}
missed = gold_names - resolved
```

Resolved recall can drop when the resolver picks a verbose canonical form the alias map lacks, such as "Neil Alden Armstrong". That is a scoring artifact, fixed by extending the alias map.